Storing content costs more than ordinary input, and reusing it costs far less. A million tokens written to the 1h cache is billed at $16, double the $8 base input price; written to the 5m cache, it is $10. Each later read of a million cached tokens is $0.20, or one fortieth (2.5%) of base input. These are the prompt caching prices of Claude Mythos 5.2, the model for verified organizations; cache read rates differ on other Claude models.